**Cutting off a request that never ends**

A poll of Claude Managed Agents events can hang forever in Python despite a configured timeout, because each arriving byte resets the read timer in `requests` and `httpx`. Server heartbeats, a faulty proxy or a stuck chunked-encoding body are enough to cause it, and no built-in total wall-clock option exists in either library. Measure elapsed time in the loop with `time.monotonic()` and cancel from outside, using a watchdog thread or the call below, where `fetch_events()` stands for your own async `httpx` request:

```python
response = await asyncio.wait_for(fetch_events(), 120)
```

The settings that fail to give this guarantee are per-chunk timeouts such as `timeout=(5, 60)` and `httpx.Timeout(120)`.